A backend engineer at a young company is sketching an agent product and wants to see how another startup assembled its stack and how quickly it shipped. Duvo, which builds AI agents for retail and CPG operations, is one example. It is built entirely on Claude. To orchestrate across workflows it uses the Claude Agent SDK, a collection of tools for building agents on top of Claude Code. Every API call Duvo makes runs under Anthropic's Zero Data Retention mode. On timing, Anthropic's case study of Duvo reports that the company reached production deployment within days of adopting the Claude Agent SDK. That figure describes Duvo's own adoption of the SDK, which is separate from the eight weeks on average that Duvo takes to bring a customer from first conversation to production deployment with measured savings.